**How to get a new MCP tunnel from the Claude API**

A developer who wants a new tunnel for MCP (Model Context Protocol) traffic sends a POST request to `https://api.anthropic.com/v1/tunnels` and includes `anthropic-beta: mcp-tunnels-2026-06-22` among the headers. That beta header is mandatory because the feature is a research preview, which also means its behavior can shift with no deprecation period. The operation is called Create Tunnel, written `POST /v1/tunnels`, and it is one part of the Claude API's Tunnels API.